A successful response is no proof that plugin metadata is complete. Consider a sync job that copies plugin details from a Claude Enterprise organization into an internal catalog: if it runs while the customer-managed encryption key is unavailable, it can receive `null` in `release_notes`, `components`, `description`, `display_name`, and `manifest_version` for every plugin and version returned. Treating those as undeclared values would be a mistake, since the outage alone can produce them. This is how Plugins API reads and lists, such as `GET /v1/organizations/plugins`, normally behave until the key is restored.